**Q: Someone told me that once a Claude Tag channel has a `reply_mode` saved, you can't put it back to null. Is that true? And what does null do in the first place?**

It is true: a stored reply mode can be changed but never cleared. The `reply_mode` setting controls how Claude takes part in a Slack channel, with the options `always_awake`, `automatic`, `mention_only` and `thread`. According to the Anthropic Terraform provider's reference for the `anthropic_beta_claude_tag_slack_workspaces` data source (public beta), null on a channel means the channel stores no reply mode yet. Claude then follows the reply mode chosen in Slack, if one was chosen, and otherwise uses `automatic`.